**For Claude Workload Identity Federation on Kubernetes, I always register the cluster API server's URL as the issuer, right?**

Not always. The issuer, meaning the party whose signed tokens Anthropic accepts in Workload Identity Federation (WIF), depends on how your cluster is run:

- **AWS EKS, Google Cloud GKE or Azure AKS:** these managed services have a provider-managed issuer URL, and Anthropic's guide for each cloud shows where to find it.
- **Clusters running SPIRE:** the SPIRE OIDC Discovery Provider is the issuer, in place of the cluster API server. Follow the WIF guide for SPIFFE.
- **Anything else:** for another distribution, or a managed provider outside those three, register whatever issuer URL the cluster reports.

To see the reported URL for that last case, run:

```bash
kubectl get --raw /.well-known/openid-configuration | jq -r .issuer
```